# Who can fix a missing file body?

At an orchard cooperative, the developer of the upload screening service files a request with the Owner every time a file arrives without its bytes. Sometimes the Owner replies that the setting is already on.

Inference hooks (Claude Enterprise organizations only) describe each upload covered by a beta file check in a file frame. When the file isn't included, `content` says why:

```json
{
  "type": "not_sent",
  "reason": "not_supported"
}
```

`not_enabled` means the organization hasn't turned content on, which is the case worth raising with an Owner, who controls **Send file content**. `not_supported` means the upload route doesn't send content. `null` means neither fits.

In all three cases the AI security server decides from the rest of the frame by its own policy. `sensitivity_labels`, the Microsoft Purview label result, doesn't depend on whether `content` holds the file.